When Claude's permission checker keeps flagging or stopping an action that an admin is willing to allow in Slack sessions, the admin can approve it ahead of time. In Claude Tag this is done by describing the action in an ordinary sentence for the channel, workspace, or organization concerned. These sentences are known as **Auto mode allow rules** in the Claude Tag admin settings.